Beatriz administers a Claude Enterprise organization, and department heads want to know what each claude.ai Project costs. The Claude API's beta Get Cost By Dimension endpoint breaks spend out that way:

```http
GET /v1/organizations/analytics/cost?starting_at=2026-09-01T00:00:00Z&group_by[]=claude_project_id
anthropic-beta: analytics-usage-cost-2026-08-24
```

`group.claude_project_id` is the Project ID, for example `claude_proj_...` or `chan_...`, and never the Project name, so readable labels must come from her own mapping. The dimension is for Claude Enterprise organizations only. Where an organization can't use it, a request that groups or filters by it gets a 400.

Her next idea, narrowing the report to one department's RBAC (role-based access control) group, will not work in the same request. Grouping by `claude_project_id` cannot be combined with `group_by[]=rbac_group_id` or with the `rbac_group_ids[]` filter, so the group view has to be a separate call.